The Explanatory Output Style plugin for Claude Code works through a SessionStart hook, a hook that runs as a session begins. The hook injects additional context into every session, and that context instructs Claude to provide brief educational explanations before and after writing code. The requested format is a block with an `★ Insight` heading and 2-3 key educational points:

```
`★ Insight ─────────────────────────────────────`
[2-3 key educational points]
`─────────────────────────────────────────────────`
```